A ranked report with quoted evidence is the output of a security review that looks at agent sessions after they have finished. Its transcripts can come from Claude Managed Agents sessions, Messages API logs or Agent SDK logs. The developer states what each agent is allowed to do and writes rules in code to flag anything that looks off, after which Claude reviews every session in a dynamic workflow, with the developer's code checking its custom tool calls. The notebook in anthropics/claude-cookbooks, whose Parts 1 and 2 work offline, is `CMA_agent_security_review.ipynb`.